**With US-only inference on, does everything Claude does with our Slack and Google Drive connectors stay in the US too?**

That isn't something the setting controls. US-only inference, available on usage-based Claude Enterprise plans, determines only where Claude's models process your requests. Connectors and third-party services fall outside it.

When Claude works with a connected service such as Slack or Google Drive, that service handles data on its own infrastructure, and that infrastructure may be located outside the United States. Turning on the toggle doesn't change where those providers operate. For example, if Claude answers a question using a Google Drive file, Claude's inference runs on US servers, while Google Drive's processing happens on Google Drive's own systems.